**Resuming after `pause_turn` with the advisor tool**

*Do I send "continue" as a user message, or fake a `tool_result` for the advisor?*

Neither is needed. When a Claude Messages API response stops with `pause_turn` and an advisor call pending, append the assistant message untouched, `server_tool_use` block included, and resend with the same advisor tool and beta header. In the Python SDK:

```python
messages.append({"role": "assistant", "content": response.content})

response = client.beta.messages.create(
    model="claude-sonnet-5",
    max_tokens=16000,
    betas=["advisor-tool-2026-03-01"],
    tools=[{"type": "advisor_20260301", "name": "advisor", "model": "claude-opus-5-6"}],
    messages=messages,
)
```

The API executes the pending advisor call, and the executor model (`claude-sonnet-5` here) continues its turn in the new response. If that response pauses as well, do the same thing again. Requests that enable Resumable Messages (beta) continue with the resumption token.